On a raw HTTP call to the Claude API, `x-api-key` does the job of authentication. Its value is the developer's API key. In a shell session the key can be exported as `ANTHROPIC_API_KEY` and then expanded into the header line of each cURL command. When the key is scoped to the whole organization, the request also needs `anthropic-workspace-id`, except on Admin API requests, which refuse that header.

```bash
export ANTHROPIC_API_KEY="your-api-key"
```

```bash
-H "x-api-key: $ANTHROPIC_API_KEY"
```